**Claude Duet and projects**

*Does Claude Duet get to see every project I have? And can it send messages into my older projects?*

No on both counts. Claude Duet can work with your Claude projects (the workspaces that hold their own chat histories and knowledge bases), and you decide which of them it sees.

Messaging has a firm limit: Claude Duet can't message classic projects. "Classic" means the earlier version of projects, as opposed to the new version that is rolling out in stages in beta. If your older projects are still on the classic version, Duet has no way to send messages to them.